Every request from a ferry operator's timetable assistant goes through a Google Cloud project, so when Claude calls began returning API errors overnight, the developer drafted a ticket to Google Cloud. That assumption points at the wrong team.

The assistant uses Claude Models on Google Cloud (Anthropic managed): the Claude API, run by Anthropic, with Google Cloud providing access and billing. Support follows that division. Anthropic Support covers Claude itself, and API errors are part of that, along with models and rate limits. The developer should contact Anthropic Support through https://support.claude.com/en/articles/9015913-how-to-get-support, even though the call traveled through Google Cloud. Google Cloud Support at https://cloud.google.com/support is the destination when the trouble concerns the Google Cloud account, access, or billing.